Keeping a personal copy of a Claude artifact takes a manual step: open it, then export or download it if that choice is offered, bearing in mind that its saved data may be left behind. The links in a Claude data export are not copies. They fail once an artifact is unavailable, and they require sign-in with an active Claude account that has access.